**Q: Checking my reading of NVIDIA OpenShell's `landlock` setting: if I leave it at the default and the kernel can't enforce my file rules, the sandbox starts anyway, without them?**

Yes. Landlock is the Linux kernel feature that enforces the paths listed under `filesystem_policy` in an OpenShell policy. The default mode is `best_effort`, and when the kernel cannot enforce those paths, that mode starts the sandbox without them.

The other mode is `hard_requirement`. With it, a sandbox does not start if the kernel cannot enforce the paths. In the OpenShell self-hosted sandbox demo for Claude Managed Agents (anthropics/claude-quickstarts), `landlock` is one of the three parts of `policy.yaml`, alongside `filesystem_policy` and `network_policies`.